**I'm new to close work. What does the roll-forward skill in Month End Closer actually build?**

It builds a roll-forward schedule for a balance-sheet account, which is a schedule showing how the account got from its opening figure to its closing one. The roll-forward skill, part of the Month End Closer plugin in the Claude marketplace, follows this relationship: beginning balance plus activity less reversals equals ending balance. Each of those components is tied to the general ledger (GL), meaning that the beginning balance, the activity, the reversals and the ending balance all trace to the ledger. The skill is intended for use in month-end close packages.